How large is the market in which a company competes? Claude answers that question during company research with three market figures and one rate. The figures are TAM (total addressable market), SAM (serviceable addressable market) and SOM (serviceable obtainable market), and the rate is current penetration. These four items form the market-sizing part of Step 5, Industry Analysis, within Task 1 of the initiating-coverage skill in Anthropic's financial-services GitHub repository.